Anthropic's multi-agent research system, documented by its research team in "how we built our multi-agent research system," uses a lead agent that analyzes a query and spawns multiple subagents to investigate different facets in parallel. Each subagent searches independently and returns distilled findings. In "Building multi-agent systems: When and how to use them" (January 23, 2026), Anthropic reported that multi-agent search had shown substantial accuracy improvements over single-agent approaches by allowing exploration across larger information spaces.